`@modelcontextprotocol/hono` and `@modelcontextprotocol/fastify` are the Hono and Fastify adapters of the Model Context Protocol (MCP) TypeScript SDK v2, available alongside the Express one. On web-standard runtimes, namely Cloudflare Workers, Deno and Bun, exporting the handler from `createMcpHandler` is the whole mount. Checks on the `Host` and `Origin` headers should still be placed in front of it, as the SDK's web-standard docs at `https://ts.sdk.modelcontextprotocol.io/v2/serving/web-standard.md` describe.

```typescript
const handler = createMcpHandler(createServer);
export default handler;
```